Several attempts with a cheap model can add up to more than a single attempt with an expensive one. That is why retry rates deserve careful analysis during a modernization pilot, the initial run on a small part of the codebase. Anthropic's September 2026 code modernization guide gives this caution alongside an option it allows: escalating to a more expensive model when a cheaper model's change does not meet the certificate of correctness conditions.